Two planning questions come up for a large asynchronous Claude job: how to split it, and when to download the output. Split it so that no submission exceeds 100,000 requests or 256 MB; a job of 250,000 small requests therefore needs at least three submissions. Download each submission's results no later than 29 days after it was created. Both figures are limits of the Message Batches API (`POST /v1/messages/batches`).